Agents that write listings for a pet-adoption site keep pausing almost as soon as they begin. The developer meant to allow $5 per batch and entered `"5"` as the limit.

In Claude Managed Agents (beta, header `managed-agents-2026-04-01`), a session budget, the hard spend ceiling attached when a session is created, is expressed in US cents. The value `"5"` therefore allowed five cents. Five dollars is written as `"500"`, as in this Python call with an existing `agent` and `environment`:

```python
session = client.beta.sessions.create(
    agent=agent.id,
    environment_id=environment.id,
    budget={
        "type": "limit",
        "max_list_cost": {"amount": "500", "currency": "USD"},
    },
)
```

By the same rule, `"125"` caps a session at $1.25 and `"50"` caps it at 50 cents. The paused sessions need not be thrown away: updating a budgeted session's cap to `"500"` resumes the work that its budget paused.